**Q: If I put several support tickets into one Claude API request instead of sending them singly, that's purely a plumbing change, isn't it? Same model, same instructions.**

It isn't only plumbing. Packing several items into a request is a legitimate way to help a job finish sooner, but it changes what the model reads: each ticket now arrives together with others rather than alone. You therefore can't assume the answers match what single requests produced. Run your eval on the packed version, and time it beside the current setup on the same tickets in the same run. Call it an improvement only if quality held and the wait fell. Without an eval, packing stays a proposal, and any timing should be labeled "quality not checked".